A recipe app's C# backend has two Claude features: a simple ingredient substitution prompt, and an experimental meal planner that relies on a beta capability. The developer copied the substitution code to start the planner, switched the call to the beta path, and is unsure whether the copied types still apply.

In the Anthropic C# SDK, each client path has its own family of types. Calls through `client.Messages.*` use the non-beta types from `Anthropic.Models.Messages`. Calls through `client.Beta.Messages.*` use the types from `Anthropic.Models.Beta.Messages`, such as `BetaMessage` and the `BetaTool*` classes. The planner therefore needs its import changed along with its call path:

```csharp
// Substitution file, calls client.Messages.*
using Anthropic.Models.Messages;
```

```csharp
// Planner file, calls client.Beta.Messages.*
using Anthropic.Models.Beta.Messages;
```

The substitution feature can stay on the non-beta Claude API path unchanged.